The `git push ref` log line on a self-hosted Claude Managed Agents server is not proof that a push was accepted. Its `outcome` can read `ok` even when the Git host rejected the push. To confirm that an agent's work is saved, look at the branch on the Git host.